**Q: Is a memory store's name only a label for humans, or does it affect anything else? And how long can it be? I'm looking at the output of `anthropic_beta_memory_stores` in Terraform.**

The name does two jobs. In the `anthropic_beta_memory_stores` data source of the Anthropic Terraform provider (public beta), `name` is a String holding the store's human-readable name, and it is 1–255 characters long. It also affects the store's mount path: the slug, meaning the part of the path under `/mnt/memory/` that identifies the store, is derived from this name. The data source exposes `name` as a read-only attribute on each object in `items`. Attaching a store to a session uses its `id` (`memstore_...`) rather than its name.